In the Verification Portal, the admin performs up to three actions to connect an AWS account for Amazon Bedrock zero data retention (ZDR). Signing in to the chosen Anthropic organization is required even in a browser that's signed in already. Linking the AWS account is likewise required even when a link to that organization exists, with **Customer use** as the answer to any question about the account's purpose. Accepting the **Platform Zero Data Retention terms** comes last, and a company that has already accepted them needs only the link.